**We run staging and production in separate workspaces. Does a single webhook registration cover both?**

No. Each Claude Managed Agents webhook endpoint belongs to one workspace, so you need a registration in each workspace whose events you want.

Endpoints are registered in the Claude Console, on the Webhooks page:

```
platform.claude.com/settings/webhooks?workspace=default
```

Select the workspace you want in the workspace picker, then create the endpoint there. For your setup, choose the staging workspace and register one endpoint, then switch the picker to production and register another. A signing secret is generated when each endpoint is created and is displayed only once, so store both. Managed Agents webhooks are in beta.